Aisha plans to run thousands of archived news articles through the Claude API this weekend. To learn how fast she can go, she has been sending bursts of requests and noting when they start to be refused.

She can look the numbers up instead. API rate limits can be viewed in the Rate Limits tab of Anthropic's console, according to the evaluation answers in the Claude Cookbook guide "Retrieval augmented generation" (July 2, 2024). One of those answers called the interface the "Developer Console" and the other called it the "Claude Console"; the judge model, Claude 3.5 Sonnet, treated the two names as a minor wording variation. Aisha should open the console, go to the Rate Limits tab and pace her weekend job by the values shown.